**Declaring a keyless TypeScript client after upgrading to v1**

A client can be deliberately built without an API key or token when a proxy attaches the credential on the way to the Claude API. The Anthropic TypeScript SDK lets you state this by nulling a header in `defaultHeaders`. Version 0 allowed a choice between two header names, including `"X-Api-Key": null`. Code that used that name must change for v1 (API version `2026-10-21`), where the only accepted signal is `Authorization: null`:

```typescript
const client = new Anthropic({
  defaultHeaders: { Authorization: null }
});
```